An IT administrator named Tomasz pushes a Claude Code configuration file to every Windows laptop in the engineering department. After a round of updates, developers report that the company-wide settings no longer seem to apply, even though the file still sits in `C:\ProgramData\ClaudeCode\`.

The cause was a breaking change in Claude Code 2.1.75, released on March 13, 2026. That version removed the deprecated Windows fallback location for managed settings, the settings file an administrator deploys for users:

```
C:\ProgramData\ClaudeCode\managed-settings.json
```

From 2.1.75 on, the file belongs here instead:

```
C:\Program Files\ClaudeCode\managed-settings.json
```

Tomasz should change his deployment script to write to the `Program Files` path. Running `claude --version` on a laptop shows whether it has reached the version that dropped the old location.